One failing helper should not bring down a whole Claude agent team. In the Claude Cookbook's lead-and-helpers latency notebook, a helper that throws an exception gets the status "crashed", and the lead receives a crash message in place of findings. A failure in the lead is different: with nobody to report to, the error propagates to the caller. Runaway loops are bounded as well, ending with a "stopped after max_turns" message at a default of 40 turns (`run_team` gives helpers 15). All of this lives in the Python coroutine `run_agent`.